**Review volume of the security-guidance plugin**

The security-guidance plugin in Claude Code makes roughly one review call for each turn that changes files, plus one deeper review for each commit. A turn is one round in which the user sends a message and Claude works and replies. The commit review is agentic, so a single commit may take several model turns. Caps apply to both: the end-of-turn review covers up to 30 changed files and fires at most three times in a row, and commit and push reviews stop at 20 per rolling hour.